# A pairing session: pricing an order-lookup tool on the Claude API

*A new engineer has written a tool that looks up orders in the team's own database, and asks a senior colleague about cost.*

**New engineer:** Claude will call this lookup often. Do we pay Anthropic per call?

**Senior:** Not for this one. It runs in our application, which makes it a client-side tool, and those requests are priced like every other Claude API request. Extra usage charges can arise with server-side tools, the ones Anthropic runs. Web search is the standard example, with a charge for each search performed.

**New engineer:** So the lookup is free?

**Senior:** It still consumes tokens. The bill counts the total input tokens the model receives, and that includes whatever we put in the `tools` parameter. Then it counts the output tokens generated. The third part, usage-based pricing, only matters when a server-side tool is involved.

**New engineer:** What about the call and the order data?

**Senior:** Claude requests the lookup with a `tool_use` content block, and those blocks add tokens in responses and in requests too. We answer with a `tool_result` block, which adds tokens to the request we send. A lookup that returns an entire order history makes that request bigger than one that returns a single order.

**New engineer:** Some turns are just greetings. If I set the tool choice to `none` there, does the overhead go away?

**Senior:** Only if you also leave the tools out. The API adds a system prompt that enables tool use, and the per-model counts for it apply when at least one tool is provided. With no `tools` in the request and a tool choice of `none`, the additional system prompt tokens are 0.